A credit associate lays two company summaries side by side. One lists revenue as "4,916", the other uses small figures with a single decimal, and neither shows a dollar sign in the cells. She needs to know how to read them.

The column header tells her. The tear-sheet skill in the S&P Global plugin, in Anthropic's anthropics/financial-services repository on GitHub, labels units in headers such as "Revenue ($M)" and not in individual cells. Cells hold plain numbers with commas as thousands separators and no dollar signs, so a revenue cell shows "4,916" and not "$4,916".

Currency is USD, reported in millions unless the company's revenue exceeds $50B. Above that threshold, the skill switches to billions with one decimal. The first summary therefore shows a company in millions, and the second a company large enough to be reported in billions.